**Comparison: two ways of building for Horizon OS in the Meta VR plugin**

The Meta VR plugin in the Claude marketplace includes Metavr, a component that runs on the user's computer, and a set of skills such as `hz-android-2d-porting`, `hz-api-upgrade`, `hz-immersive-designer`, `hz-iwsdk-webxr`, `hz-metavrx-layout-sdk` and `hz-metavrx-ui-set`. The last three build things, and they differ in what they produce and in the toolkit they use.

| Skill | What it builds | Toolkit | Topics named in the listing |
|---|---|---|---|
| `hz-iwsdk-webxr` | WebXR experiences for Meta VR and Horizon OS | Immersive Web SDK (IWSDK) | ECS architecture, Three.js integration, spatial UI |
| `hz-metavrx-layout-sdk` | Multi-window Meta Horizon OS experiences | MetaVrx Layout SDK, in Jetpack Compose or React Native | Includes framework selection, setup, anchoring, semantic offsets, window promotion |
| `hz-metavrx-ui-set` | App UI for Meta VR and Horizon OS | MetaVrx UI Set | Includes UiSetTheme, buttons, cards, controls, dialogs, dropdowns, inputs |

The first way is the web. `hz-iwsdk-webxr` is intended for creating web-based VR/MR apps for Quest Browser.

The second way uses the two MetaVrx toolkits, which share a name but do different jobs. The Layout SDK is for experiences made of several windows, while the UI Set is a component library and design system for an app's interface. The listing also describes their frameworks differently: `hz-metavrx-layout-sdk` names both Jetpack Compose and React Native, whereas the MetaVrx UI Set behind `hz-metavrx-ui-set` is described as a Jetpack Compose library.